HIPAA readiness can be enabled in the Claude Console on Claude Models on Google Cloud (Anthropic managed) when three requirements are met. The organization has active negotiated pricing with Anthropic, it has no zero data retention (ZDR) arrangement, and you open the Console with the `roles/claude.admin` role. Once pricing takes effect, the **HIPAA compliance** card may need a day or more to show up. If the organization falls short of the requirements, or the card remains missing, contact your Anthropic account representative or the Anthropic sales team.